If you want a mechanism you can run rather than a still picture, say so in your message to Claude. A request for an "interactive, dynamic visualization" of an orbit got a version the student could operate, and wording like "let me adjust" or "something I can play with" pushes the same way. Plain descriptions usually lead to a static image. Word choice is what shapes Claude's inline visual.